**Adding settings to an older command file**

Years of shortcuts sit in Beatriz's `.claude/commands/` folder, including `deploy.md`. She has seen teammates put settings at the top of their `SKILL.md` files and wonders whether she must convert everything to get the same options.

She doesn't have to. In Claude Code, custom commands have been merged into skills and existing command files keep working. A command file in `.claude/commands/` accepts the same frontmatter fields as a skill's `SKILL.md`, except `name` and `paths`. Frontmatter is the YAML block between `---` markers at the top of the file, so she can add this to `deploy.md`:

```yaml
---
description: Deploy the application to production
disable-model-invocation: true
---
```

That stops Claude from invoking the command on its own. A command that needs supporting files such as scripts should be converted to a skill, for example by moving it to `.claude/skills/deploy/SKILL.md`.